A logistics startup has an agent that reconciles shipping invoices every night. Some mornings no session exists at all, and the developer has been guessing at the cause by comparing timestamps.

Claude Managed Agents (beta, header `managed-agents-2026-04-01`) keeps the answer. A scheduled deployment, which starts an agent session on a cron schedule, writes a deployment run record for every trigger attempt. A failed record carries an `error` whose `type` explains why session creation was rejected. The types include `environment_archived_error`, `agent_archived_error`, `vault_not_found_error`, `vault_archived_error`, `session_rate_limited_error` and `unknown_error`.

In the Python SDK, which sets the beta header automatically for these calls, the developer lists only the failures:

```python
for run in client.beta.deployment_runs.list(deployment_id=deployment.id, has_error=True):
    print(run.created_at, run.error.type, run.error.message)
```

A line reading `environment_archived_error`, for example, points straight at an archived environment.